`currency` and `period` set the context for a `BetaSpendSummary`, the per-member effective-limit row in the Claude API's beta organization API. `currency` is the ISO 4217 code of the organization's billing currency, for example `"USD"`, and both `amount` and `period_to_date_spend` are measured in it. `period` names the period for which the row reports its effective limit and spend.

```json
"currency": "USD",
"period": "daily"
```